**When a user plugin installs without a question**

A plugin made up only of remote MCP servers and of skills that pre-approve no tools through `allowed-tools` starts nothing on the device by itself. Claude Desktop 20.10192.0 or later on third-party (3P) lets a user add such a plugin without the usual question about continuing. Uncertainty brings the question back, as when the app can't read the plugin's files beforehand. Version 20.3155 waives the confirmation for uploaded, text-only plugins containing nothing able to run code or hand Claude a tool.